**Q: Logs show `stop_reason: "tool_use"` on a Claude Messages API response. Is that an error state?**

It is a normal outcome. That stop reason means Claude wants your application to run client tools, the tools whose code executes on your side. The response's content holds one or more `tool_use` blocks, so handle the possibility of several.

Each block exposes three things you need: `name` for the tool, `input` for its arguments, and `id`, which you repeat when returning the result. In the Python SDK, the first block can be read like this:

```python
tool_use = next(block for block in response.content if block.type == "tool_use")
print(tool_use.name, tool_use.input, tool_use.id)
```

For a weather question, `name` could be `get_weather` with `input` of `{"location": "San Francisco, CA"}`.